An online chess school's engineer has a homemade teardown script: delete things, sleep a minute, hope that they are gone. She is about to point it at the Helm release that connects Claude to the lesson database.

For an MCP tunnel in Claude Enterprise, once an Owner has removed the tunnel's connectors, a Helm install is stopped in three moves. Scale the deployment to zero, wait until the gateway pods are deleted, and then uninstall:

```bash
kubectl -n mcp-tunnel scale deployment/mcp-tunnel --replicas=0
kubectl -n mcp-tunnel wait --for=delete pod --timeout=330s \
  -l app.kubernetes.io/instance=mcp-tunnel,app.kubernetes.io/component=gateway &&
  helm uninstall mcp-tunnel -n mcp-tunnel
```

The `&&` lets the uninstall run only after a successful wait. If the wait times out, she checks `kubectl -n mcp-tunnel get pods` for a stuck pod before running the commands again. An install with another name uses it in place of `mcp-tunnel`.